Password resets and printer trouble make up most of what an IT helpdesk bot built on Claude handles. Its developer left an admin token in one tool's description. A client university holds its own storage for safety data and also sends requests, but the developer reasons that such dull traffic will never be flagged, so the token will never surface.

Enterprise Frontier Safeguards (EFS) on Claude Platform doesn't support that reasoning. Transcripts, the readable copies of prompts and responses, do arrive only for requests that lead to a Safety Case. However, a customer who holds the EFS bucket and sends requests might infer text that the vendor adds to those requests even when no Safety Case arises. That includes the system prompt, tool definitions, and tool results. The developer should remove the token and check every other piece of added text for secrets.